Claude's voice and tone drew a particularly good response from users of Gamma, the AI-powered presentation platform, when the company tested Claude 3 Haiku against its previous large language model. Anthropic's customer story says users appreciated Claude's more neutral tone and its ability to adapt to different audiences. Co-founder Jon Noronha explained the background: "People had been frustrated that the tone of all of these presentations sounded the same."